Months ago, two cofounders finished a thorough study of their rivals and their market. Since then, user conversations have moved their focus from freelancers to small agencies, and one of them asks whether the old study still counts.

Anthropic's Founder's Playbook says that market research and competitive mapping are not a one-time exercise. Founders keep making discoveries and evolving their thinking through the MVP (minimum viable product) and Launch stages, which follow the Idea stage, so the guide tells them to repeat the exercises whenever the hypothesis evolves.

Their hypothesis has changed, so the work is due again. That means asking Claude to remap competitors by tier, having Claude Cowork synthesize competitor reviews, rechecking the market-size assumptions, and reassessing which external trends help or hurt the new version of the idea.